**`com.anthropic.sdk.csharp*` decides where Anthropic C# SDK spans go**

`com.anthropic.sdk.csharp*` is the name an OpenTelemetry tracer provider (a span collector) passes to `AddSource` to receive spans from the Anthropic C# SDK. Routing depends on this subscription, because the SDK offers no tracer-provider option in C#. Every provider that adds the name gets the SDK's spans for Claude API calls, so two subscribed providers both receive them.

```csharp
using var tracerProvider = Sdk.CreateTracerProviderBuilder()
    .AddSource("com.anthropic.sdk.csharp*")
    .AddConsoleExporter()
    .Build();
```